`ZoomVideoSDKShareStatus_Resume` is the status that the Zoom Video SDK for Windows reports when a paused screen share resumes. The Zoom plugin's screen share guide lists not handling it as the cause when a share doesn't update. Its solution is to subscribe on both `ZoomVideoSDKShareStatus_Start` and `ZoomVideoSDKShareStatus_Resume`, as the guide's sample handler for `onUserShareStatusChanged` does with its own `SubscribeToShare` helper:

```cpp
case ZoomVideoSDKShareStatus_Start:
case ZoomVideoSDKShareStatus_Resume:
    SubscribeToShare(pShareAction, userName);
    break;
```